**`claude_code_oauth_token`**

`claude_code_oauth_token` is an input of the Claude Code Base Action that authenticates with an OAuth token instead of an Anthropic API key. In the README's example the token is read from a secret named `CLAUDE_CODE_OAUTH_TOKEN`, and the step contains no `anthropic_api_key` line:

```yaml
- name: Run Claude Code with OAuth token
  uses: anthropics/claude-code-base-action@beta
  with:
    prompt: "Update dependencies"
    claude_args: '--allowedTools "Bash(git:*),Read,Glob,Grep"'
    claude_code_oauth_token: ${{ secrets.CLAUDE_CODE_OAUTH_TOKEN }}
```